A backend developer for an online ticket shop hears that checkouts failed for a stretch of last night. The logs are in Sumo Logic, and she wants the error lines from that window only, counted up so she can see which failure was most common.

The Log Search capability of the Sumo Logic plugin for Claude covers this request. It runs Sumo Logic queries with time-range filtering, aggregation and auto-parsing. Time-range filtering confines the search to the hours she names, and aggregation combines the matching records into summary results such as the counts she wants. The query runs through one tool:

```
log-search___runLogSearch
```

Because the plugin works through natural language, she can describe the window and the grouping in her own words, and Claude runs the Sumo Logic query with that tool.